# Reference table: HubSpot built-in association type IDs

When two HubSpot CRM records are linked through the v4 associations API, a numeric `associationTypeId` identifies the kind of link. The hubspot plugin in anthropics/claude-tag-plugins records the built-in IDs for common pairs of object types. Each ID applies to one direction only, so the table gives both directions of a pair side by side.

| Pair (A, B) | A → B | B → A |
|---|---|---|
| contact, company | 279 | 280 |
| contact, company (primary) | 1 | 2 |
| deal, contact | 3 | 4 |
| deal, company | 341 | 342 |
| deal, company (primary) | 5 | 6 |
| ticket, contact | 16 | 15 |
| ticket, company | 339 | 340 |
| ticket, company (primary) | 26 | 25 |
| ticket, deal | 28 | 27 |
| deal, line_item | 19 | 20 |
| quote, deal | 64 | 63 |

Engagements, meaning calls, emails, meetings, notes and tasks, are listed only in the direction toward a contact: call → contact is 194, email → contact is 198, meeting → contact is 200, note → contact is 202 and task → contact is 204.

These numbers cover the common pairs and come with a warning from the plugin's API reference. A stale or misremembered ID silently links the wrong records, and an account may also define custom labels that are absent from the built-in set. When in doubt, the IDs should be discovered live with `GET /crm/v4/associations/{from}/{to}/labels`, which returns the type IDs and labels between two object types.